A consultancy serves three clients: one calls Anthropic directly, one uses AWS, one uses Google Cloud. Omar has been keeping three copies of the code that builds chat payloads and wants to collapse them.

For the beta Claude Managed Agents Send Events endpoint, one builder is enough. The examples for all three platforms post an identical body:

```json
{"events": [{"content": [{"text": "Where is my order #1234?", "type": "text"}], "type": "user.message"}]}
```

What varies is the URL, the authentication and the workspace. The Claude API example uses `api.anthropic.com` with an API key as bearer token. Claude Platform on AWS uses `aws-external-anthropic.$AWS_REGION.api.aws`, SigV4 signing and an `anthropic-workspace-id` header. Google Cloud (Anthropic managed) uses `claude.googleapis.com`, a `gcloud` access token and a workspace ID in the path. Omar keeps the payload code shared and moves only those settings into per-client configuration.